Quote-build, a skill in Anthropic's Claude for Manufacturing plugin, keeps setup hours and run hours separate at every quantity break and at every rung of its hours ladder. The ladder ranks sources of hours per operation, best first: routing, closed-job actuals, the confirmed design and first principles. Where a source gives only a lumped total, the skill says that the split is unknown and never re-amortizes that total. For the break arithmetic it uses the highest rung that does carry a split.